Attendees of a trade conference approved `openid email offline_access` in the event app. Its routine renewals ask for `openid` alone, and now the developer needs each attendee's current address for a schedule mailing. He fears the slimmer renewals gave up that permission.

They didn't. With signing in with Claude, a Beta Service on Claude Platform, a refresh can send a narrower `scope`, as long as it names only scopes that the person approved. Leaving `scope` out returns every approved scope that is still turned on for the app, and this works after a narrower refresh too.

He should send the next refresh without `scope`, then read the token response's `scope` field, which lists the granted scopes. If `email` is among them, the ID token has the account's current address, which counts as unverified if it differs from the one stored at sign-in.